**Claude Opus 4.8 and Claude Opus 5 pricing**

Claude Opus 4.8 and Claude Opus 5 have the same token prices. Input costs $5 USD per million tokens and output costs $25 USD per million tokens. Prompt cache reads on these two models cost $0.50 USD per million tokens. That cache read figure is specific to the model: Claude Fable 5.2, for comparison, charges $0.20 USD per million tokens for cache reads.